A ferry operator's timetable assistant reaches Claude through Amazon Bedrock (bedrock-runtime). Its developer pastes the same logging lines around every call and wants one shared place for them, provided that works on this platform.

Anthropic SDK middleware fits. It is a hook that runs your code before a request is sent and after its response is received. On Amazon Bedrock (bedrock-runtime), it has the status Available for the Messages API with all models. Amazon Bedrock, Claude Models on Google Cloud (Google managed) and Microsoft Foundry are in the same position, and on these four platforms the Messages API is the only API listed as supporting middleware.

The assistant's Messages calls can therefore share one logging middleware registered at client creation. Middleware for Managed Agents, a beta, is listed for other platforms: the Claude API, Claude Platform on AWS and Claude Models on Google Cloud (Anthropic managed).